**Q: Quick check: the Artifact tool's size cap went up to 32 MiB?**

Correct. Claude Code 2.1.352 changed the Artifact tool to publish pages and files of up to 32 MiB. The earlier limit was 23 MiB, so the release added 9 MiB of room. The two figures are easy to swap, since they use the same digits: 23 MiB is the old limit and 32 MiB is the one introduced in 2.1.352. The limit covers both things the Artifact tool publishes, pages and files. A 30 MiB file, for example, was over the earlier limit and fits under the new one.